**Q: Got `cannot_sign_out_primary_owner`. I assume a more powerful key would get past it?**

No key will. In the Claude platform's beta organization Users API, `cannot_sign_out_primary_owner` means the member you tried to sign out is the organization's primary owner, and no API key or token can sign out the primary owner. The error comes back with HTTP status 400 from the Sign Out User endpoint:

```
POST /v1/organizations/users/{user_id}/sign_out
```

A similarly named error, `cannot_sign_out_owner` (HTTP 403), is different. It applies to an owner or a member with owner permissions, and in a Claude Enterprise organization an API key with the `write:members` scope can sign that member out. The primary owner has no such exception.